Sixteen tools make up one Claude marketplace connector for field lead capture. Four have names beginning with list: `list_capture_points`, `list_drafts`, `list_forms` and `list_tasks`. Three begin with get: `get_creation_contract`, `get_draft` and `get_lead`. The other nine are `capture_point_stats`, `capture_velocity`, `create_draft`, `data_quality`, `plan_for_goal`, `search_leads`, `setup_health`, `unused_capabilities` and `who_to_follow_up`. Together they are the tool set of Mojo — Pocket Capture.